Three properties matter when deciding whether an existing Java codebase can talk to Claude without upgrading its runtime. The runtime has to be Java 8 or newer. Calls to the Claude API may be made in either synchronous or asynchronous style. Each request is assembled step by step through a builder, as in `MessageCreateParams.builder()`. The library with these properties is the Anthropic Java SDK, installed as `com.anthropic:anthropic-java`, and its API calls are written identically on every JDK that it supports.